# Review comments: a Python function that labels project cost rows

The pull request labels rows from a Usage and Cost Analytics API cost report grouped by claude.ai project, a beta capability for Claude Enterprise organizations with access to project tags. Its description says that `names` maps `project_id` to `project_name`, built from Get Chat Project Usage only, and requests a new credential for that lookup.

```python
def label(rows, names):
    out = {}
    for row in rows:
        out[names[row.group.claude_project_id]] = row.cost.amount
    return out
```

**What is right.** Reports carry project IDs and no names, so a second call to the Claude Enterprise Analytics API is needed. The join is also correct: the row's `claude_project_id` matches the response's `project_id`, and the label comes from `project_name`.

**1. Drop the credential request.** The name lookup uses the same Analytics API key as the cost report.

**2. One endpoint is not enough.** Get Chat Project Usage covers IDs that begin with `claude_proj_`. IDs that begin with `chan_` belong to the new projects experience and resolve through Get Project Usage. Fill `names` from both.

**3. Names can be missing.** Either endpoint can leave a project without a name, and a row with no project has a `null` ID. Direct indexing is unsafe in both cases.

**4. Keying by name can overwrite money.** A project upgraded to the new projects experience can be listed under two IDs and so have two rows. If those IDs resolve to the same name, the second assignment replaces the first.

Suggested version, which keeps every row:

```python
def label(rows, names):
    out = []
    for row in rows:
        pid = row.group.claude_project_id
        name = names.get(pid) or pid or "No project"
        out.append((pid, name, row.cost.amount))
    return out
```